Priya administers her university lab's Anthropic organization. A departing colleague left her one ID and a note: look this record up, correct it, and retire it when the term ends. The note's URL begins with `/v1/organizations/federation_issuers/`.

That record is a federation issuer, and the Anthropic TypeScript SDK handles a single one with three beta methods, each taking the issuer's ID first and a params object second. `retrieve` sends GET /v1/organizations/federation_issuers/{federation_issuer_id}. `update` sends POST to that same path. `archive` sends POST to the path with `/archive` appended. Every one of the three returns a `BetaFederationIssuer`, so she can handle the results with the same code.

```ts
const issuers = client.beta.organization.federation.issuers;
await issuers.retrieve(federationIssuerID, { ...params });
await issuers.update(federationIssuerID, { ...params });
await issuers.archive(federationIssuerID, { ...params });
```

In this code, `client` is the SDK client and `params` is each call's own set of parameters.